**Code review: mixed permission policies on an ops agent**

*Context: Python SDK, Claude Managed Agents (beta). The application relays text from untrusted end users into sessions as `user.message` events.*

The first draft set the `auto` permission policy, under which the server evaluates each tool call, on every tool including bash. The revision reads:

```python
agent = client.beta.agents.create(
    name="Ops Agent",
    model="claude-opus-5-6",
    mcp_servers=[
        {"type": "url", "name": "github", "url": "https://mcp.example.com/github"},
    ],
    tools=[
        {
            "type": "agent_toolset_20260401",
            "default_config": {
                "permission_policy": {"type": "auto"},
            },
            "configs": [
                {"name": "bash", "permission_policy": {"type": "always_ask"}},
            ],
        },
        {
            "type": "mcp_toolset",
            "mcp_server_name": "github",
            "default_config": {
                "permission_policy": {"type": "auto"},
            },
        },
    ],
)
```

**Comment 1: the bash override is right.** One agent can combine policies. Here both toolsets default to `auto`, and the `configs` item makes bash wait for approval on every call.

**Comment 2: the reason for it.** The server treats whatever arrives in `user.message` events as the developer's intent. Relayed end-user text gets that same standing even though we don't trust it, so an end user's words can lead the server to allow a call. Any tool that we would not let that person run unreviewed belongs on `always_ask`.

**Comment 3: check the GitHub tools against the same test.** The `github` toolset is entirely on `auto`. If one of its tools fails the test above, add a `configs` array to the `mcp_toolset` entry. It works like the one on the agent toolset, with `name` holding the tool name as the MCP server reports it.

**Comment 4: keep `auto` explicit.** Dropping the `default_config` blocks would change behavior. In the API no toolset defaults to `auto`: the agent toolset would fall back to `always_allow` and the MCP toolset to `always_ask`.